# Decision guide: what to pin in Claude Code, by provider and version

Pinning sets a specific model version for a Claude Code alias such as `opus` or `sonnet`, so that you decide when users move to a new model. It belongs before rollout on any of five platforms: Amazon Bedrock, Google Cloud's Agent Platform, Microsoft Foundry, Claude Platform on AWS, and Claude Models on Google Cloud (Anthropic managed). The questions below show what is at stake in several cases.

**Are you on Amazon Bedrock or Agent Platform?** If Claude Code's default model is unavailable, a startup check leads to a notice, and the session continues on an earlier version of that model. An Opus default with no Opus version available ends up on the default Sonnet model.

**Are you on Microsoft Foundry?** An unavailable default has two possible outcomes there: a switch to an older model, or a failed request.

**Are you running a version before v2.1.332 on Agent Platform or Microsoft Foundry?** In that case `sonnet` resolves to Sonnet 4.5, which has retired on both platforms, so requests to it fail. Foundry's default model resolves to it too. Point `ANTHROPIC_DEFAULT_SONNET_MODEL` at a newer model such as `claude-sonnet-5`, or on Foundry at the newer model's deployment name. Set `ANTHROPIC_DEFAULT_OPUS_MODEL` at the same time, because otherwise the default model on Agent Platform can become your chosen Sonnet model.

**Does that same pre-v2.1.332 deployment enforce an `availableModels` allowlist?** When the list contains `sonnet` and no Opus, swap `sonnet` for the newer model's ID.